Members of a coworking space send everything to one address: broken keycards, invoice questions, a leak above the kitchen. The community manager forwards each message by hand, and the part-time developer is unsure how to frame the automation.

This is ticket routing, a type of classification task. Claude analyzes a ticket's content and places it in one of the categories defined in advance. Those categories can rest on issue type, urgency, required expertise or other relevant factors. For the coworking space, issue type separates billing from building access, and urgency sets the leak apart.

The developer needs a classification prompt to send through the Claude API, containing the message text and asking for a one-sentence summary and the intent. Claude can write the first draft of it, using the [metaprompt recipe from the Claude Cookbook](https://colab.research.google.com/github/anthropics/claude-cookbooks/blob/main/misc/metaprompt.ipynb).